**`ntn_` tokens and `mcp.notion.com` do not pair**

An `ntn_` token is a Notion integration token, and it authenticates against Notion's REST API. Stored as a credential in a Claude Managed Agents vault, it will not work for the Notion MCP (Model Context Protocol) server at `mcp.notion.com`. The REST API and the MCP server use different auth systems, and hosted MCP servers typically require OAuth bearer tokens.